**Total beginner here. Before I ask Claude to do stats or algebra in the code execution tool, which Python libraries does it already have?**

The sandbox's Python environment comes with commonly used libraries already installed:

* **Data science:** pandas, numpy, scipy, scikit-learn and statsmodels
* **Visualization:** matplotlib and seaborn
* **Math and computing:** sympy and mpmath
* **Utilities:** tqdm, python-dateutil, pytz and joblib

For statistics, Claude can use scipy or statsmodels, and for algebra it can use sympy. You don't have to set any of them up. The container has no internet access, so Claude can't add packages at runtime and works only with the pre-installed libraries.